**Finance wants a dollar comparison of Claude Haiku 4.5 and Claude Opus 5.6 for image input. How do I build it?**

Take each image's visual-token count (one token per 28×28-pixel patch, after any downsizing) and multiply by the model's input-token price. A 1000x1000 px image uses 1,296 tokens on either model, so for 1,000 of them:

- Claude Haiku 4.5 (standard tier, $1 USD per million input tokens): about $1.30 USD
- Claude Opus 5.6 (high-resolution tier, $4 USD per million input tokens): about $5.18 USD

Size matters too. At 3840x2160 px, each image reaches 4,784 tokens on Claude Opus 5.6, and 1,000 of them come to about $19.14 USD.